Rank tracking and URL submission both fall outside the scope of one Bing-focused plugin in the Claude marketplace. Someone who needs to follow rankings or submit URLs will not get either function from it, since its listing rules out both. What it takes as input is authorized data or exports. The plugin with these inputs and exclusions is Bing Webmaster Tools - Automations.app.